# Pairing session: two developers try the Anthropic C# SDK

**Priya:** I want a .NET console program that asks Claude one question over the Claude API. Which package do I add?

**Marcus:** It's called `Anthropic`. Make a console project named `ClaudeQuickstart` and add the package inside it.

```bash
dotnet new console -n ClaudeQuickstart
cd ClaudeQuickstart
dotnet add package Anthropic
```

**Priya:** Is the client class also named `Anthropic`?

**Marcus:** No, the class is `AnthropicClient`. Put this in `Program.cs` in place of what's there.

```csharp
using Anthropic;
using Anthropic.Models.Messages;

var client = new AnthropicClient();

var message = await client.Messages.Create(new MessageCreateParams
{
    Model = Model.ClaudeOpus5_6,
    MaxTokens = 1000,
    Messages =
    [
        new UserMessageParam
        {
            Content = "Which vegetables grow well on a shaded balcony?",
        },
    ],
});

foreach (var block in message.Content)
{
    if (block.TryPickText(out var textBlock))
    {
        Console.WriteLine(textBlock.Text);
    }
}
```

**Priya:** So the whole request is one object.

**Marcus:** Yes. You await `client.Messages.Create` and give it a `MessageCreateParams` with three properties set: `Model`, `MaxTokens` and `Messages`. That last one is a bracketed list, and ours has a single `UserMessageParam` carrying the question in `Content`.

**Priya:** Our Python script names the model `"claude-opus-5-6"`. This looks different.

**Marcus:** Python and TypeScript use that string. The same model appears as `Model.ClaudeOpus5_6` in C# and `anthropic.ModelClaudeOpus5_6` in Go. The starter examples in all four languages set max tokens to 1000.

**Priya:** What does `TryPickText` do in the loop?

**Marcus:** The reply arrives as content blocks in `message.Content`. For each one, the `if` succeeds on a text block and gives us `textBlock`, whose `Text` we write to the console.

**Priya:** And to run it?

**Marcus:** Sign in with `ant auth login` or set `ANTHROPIC_API_KEY`, then type `dotnet run`.